**Where Claude Code settings files come from**

Claude Code's settings files aren't created by installation, so any that already exist on a machine or in a project came from somewhere else. Managed settings are deployed by your organization, and you neither create nor edit them. The shared project file, `.claude/settings.json`, may already be committed in a project that uses Claude Code. If it isn't there, create it at that path in the project folder.